**Two "raw" options turn up among `ant`'s flags. Which one gets rid of the quotes around a string?**

`--raw-output` (short form `-r`) does that. In the `ant` CLI for the Claude API, it behaves like `jq -r` and strips the JSON quotes from string results, for example from a field that you picked with `--transform id`.

`--format raw` is a different option. It prints the raw JSON bytes of the response body and doesn't auto-paginate. It also changes the target of `--transform`, the GJSON path that reshapes a response. On a list endpoint, the path normally runs against each item. With `--format raw`, it runs against the pagination envelope, which is the wrapper around the items.